**What does `updated_at` measure on a cloud session?**

*Newbie question. When I sort Claude Enterprise remote sessions by `updated_at`, do I get the freshest first? And why is one result a bit older than my cutoff?*

You get the opposite order. With `order_by=updated_at`, the Compliance API remote session list (`GET /v1/compliance/apps/sessions/remote`) starts with the least recently active session and moves forward in time. On this endpoint, `updated_at` records when the session's transcript last had activity.

The slightly early result is expected: sessions whose last activity came shortly before the `updated_at.gte` or `updated_at.gt` time you passed can show up in the list. Your parser needs no changes, since each entry carries the same fields that the default `created_at` ordering returns.